Sofia's project-tracking integration for Claude has so far run without a sign-in flow. Her team has now decided to add a standard authorization flow, and she asks what else must exist before it ships.

The integration is a remote streamable-HTTP MCP server, and the team chose OAuth. The last item of the deployment checklist in the `build-mcp-server` skill, from Anthropic's `mcp-server-dev` plugin, covers this case: "If OAuth: CIMD or DCR endpoint implemented — see `auth.md`."

CIMD and DCR are the auth flows that the plugin's reference files cover, and the checklist asks for an endpoint for one or the other. The item is conditional, so it applies only to servers that use OAuth. Sofia's server now does, so she opens the skill's `auth.md` reference and implements a CIMD or DCR endpoint before deploying.